**Q: I've been reading the Zoom Apps SDK breakout examples in the Zoom plugin for Claude. Am I right that the parent meeting ID is missing in the main room, and that's why the code has an `||` fallback?**

That's correct. `parentUUID`, the UUID of the original meeting, is set in breakout rooms but is null in the main room. The breakout room examples in the Zoom plugin (in the `anthropics/knowledge-work-plugins` repository) therefore fall back to the current room's `meetingUUID`:

```javascript
const { meetingUUID } = await zoomSdk.getMeetingUUID();
const context = await zoomSdk.getMeetingContext();
const parentUUID = context.parentUUID || meetingUUID;
```

Here `context` comes from `zoomSdk.getMeetingContext()`. Inside a breakout room the expression yields `context.parentUUID`, and in the main room it yields `meetingUUID`, so the same line of code works in both places.